Review season is approaching at a marketing agency, and Sofia, a department head, has a messy list of team objectives. Some need to be added, some wrapped up, a few removed, and several need notes. She wants to see which goal operations Claude has available once BambooHR is connected.

The BambooHR listing in the Claude marketplace says Claude can create or update goals and milestones, and it names its tools. The goal tools include `create-goal`, `close-goal` and `delete-goal`, along with `create-goal-comment` and `delete-goal-comment`. The list also includes `get-alignable-goal-options`, `get-goal-aggregate`, `get-goals-aggregate-v1_2` and `get-goals-filters-v1_2`. Sofia can compare these names with her own list of chores, then add the connection from claude.com/marketplace/plugins/bamboohr. The requests run as the BambooHR user who connected.